**Recognizing a Claude Tag channel object in JSON**

A JSON body whose `type` is `"slack_channel"`, and which also carries `id`, `created_at`, `updated_at`, `settings`, `slack` and `sources` at its top level, matches the example of a Slack channel set up for Claude Tag. That seven-field shape is what the Claude API shows for a 200 response to `GET /v1/organizations/claude_tag/slack_channels/{id}`, the beta endpoint called Get Slack Channel.